**Q: To hook up my Target account with the Subtotal: For Shoppers plugin, I assume I have to type my Target password into the chat with Claude. Is that how it works?**

No. When you link a retail account with Subtotal: For Shoppers, the Claude marketplace plugin for your own purchase history, Claude gives you a secure Subtotal Link, and you sign in to the retailer yourself. For a Target account, that means you do the Target sign-in on your own and give Claude no password. According to the plugin's listing, Claude never sees your retailer password. The listing also says that Claude can't place orders, so linking the account does not let Claude buy anything from the retailer.